`managed-agents-2026-04-01` is the beta header required for async tools in Claude Managed Agents, the feature that lets an agent keep working while its tool calls run. Async tools have beta status on three platforms: the Claude API, Claude Platform on AWS, and Claude Models on Google Cloud (Anthropic managed). They are offered on select models.